**A notice about seeing fewer suggestions**

Gareth, a data analyst who writes Python scripts with Claude Code, has spent the week typing his own requests and ignoring the follow-ups offered in the input box. Then this line appears:

```text
Showing fewer prompt suggestions · use one to bring them back
```

Nothing is broken. Prompt suggestions are the next prompts Claude Code proposes after a response, and the notice means they now appear less often because he left many in a row unused.

Gareth has two ways to return to the usual frequency. He can use a suggestion: `Tab` or `Right arrow` places it in the prompt input, and `Enter` submits it. He can also set an environment variable:

```bash
export CLAUDE_CODE_ENABLE_PROMPT_SUGGESTION=true
```

Either step restores the normal rate of suggestions.